**An empty timestamp on a message you just sent**

Suppose you send a `user.message` to a busy Claude Managed Agents session (a beta feature) and its timestamp comes back empty: `null`, or `None` in Python and Rust, `nil` in Ruby, `Optional.empty()` in Java, `time.Time{}` in Go. That means earlier events are ahead of it in the queue. The time gets filled in once the event finishes processing. You won't see this gap with `user.tool_result`, `user.custom_tool_result` or `user.define_outcome`, which are handled upon arrival and echoed with the time set. The field is `processed_at` (`processedAt` for Java and PHP, `ProcessedAt` for C# and Go), present on all history events.